`// @ts-expect-error`, placed directly above an undocumented parameter, silences the type error that the Anthropic TypeScript SDK's definitions would raise. Nothing checks at runtime that the request matches its type. The extra value usually travels in the query of a `GET` request or the body of a `POST` request. It is dropped without warning on `DELETE` requests, and on calls that have no query or body parameters of their own, such as `client.messages.batches.retrieve()`.

```typescript
client.messages.create({
  // ...
  // @ts-expect-error baz is not yet public
  baz: "undocumented option"
});
```